A weather tool for the Claude API needs a location, while its temperature unit can be left out and has only two possible values. The tool's `input_schema` (the JSON Schema for its inputs) expresses both points. A fixed set of values is declared with `enum`:

```json
"unit": {"type": "string", "enum": ["celsius", "fahrenheit"], "description": "Temperature unit"}
```

Parameters that are truly mandatory, and only those, go in the `required` array:

```json
"required": ["location"]
```

Everything else should stay optional and have a default.